A developer at a fitness platform upgraded his Java dependency but left an old dated beta value in his calls for user records. The responses no longer line up with the SDK's types.

The cause is a change in version 3.18.0 of the Anthropic Java SDK, released on 2026-12-07. In that release, the beta user profiles resource stopped sending a beta value by default and took on the same fields as the generally available resource, plus `policy_attestations`. It kept the enrollment URL method.

Passing `user-profiles-2026-08-18` or `user-profiles-2026-09-04` returns that older format, which the SDK's types do not describe. He should remove the old value from his calls so that responses match the types. His code that uses the enrollment URL method can stay on the beta resource.